**Q: What naming rules apply to custom headers in Claude Enterprise Inference hooks?**

Custom request headers are the static headers sent to your AI security server with every verdict request. Their names must use standard HTTP token characters, with `-` rather than `_`. Values must be printable ASCII. A name also can't collide with a reserved one:

- Request-framing headers, such as `Content-*` and `Host`
- Proxy and cookie headers
- Client-address headers, such as `X-Forwarded-*`
- The `webhook-*` signature headers
- The `X-Anthropic-*` prefix

If your server currently expects a name containing an underscore, or one in those reserved groups, pick a different name for use with Inference hooks.